Marcus runs IT for a logistics company that pays for its Claude usage through Bedrock. Developers occasionally point Claude Code at some other service, which scatters the spending across accounts. So far his only control has been a wiki page asking people not to.

A managed setting, meaning one that an administrator applies, covers this. Claude Code 2.1.285, released September 29, 2026, added `allowedProviders`, which limits the API providers a machine may use. The providers it covers are the Anthropic API, a custom endpoint, Bedrock, Mantle, Vertex AI, Foundry, Claude Platform on AWS, and a Cloud gateway.

Marcus puts `allowedProviders` in the managed settings for the company's machines and allows only Bedrock. If another team later moves to Vertex AI, he can allow that provider on their machines too.